Priya owns a video production company and has just received a long year-end contractor package. With little time before meeting her accountant, she wants to know which parts to read first.

The tax-season-organizer skill in Anthropic's small-business plugin names two parts of its 1099 prep package as carrying the most weight. The first is the missing-W-9 action list, which covers flagged contractors whose W-9 is not on file. Those gaps block filing, and the deadline is January 31.

The second is the payment processor note. A contractor paid only through PayPal or Stripe may already be getting a 1099-K, so the accountant has to decide whether a 1099-NEC is also needed. The package's full structure is set out in the skill's `reference/output-formats.md`.